**CLAUDE.md as a place for rules and session takeaways**

CLAUDE.md is the file where Claude Code conventions are recorded so that every session starts with that context. You can ask Claude Code to turn a repeated correction into a rule there:

```text
you keep using default exports when this project uses named exports. add a rule to CLAUDE.md so this stops happening
```

You can also ask for suggestions on what is worth remembering next time:

```text
summarize what we did this session and suggest what to add to CLAUDE.md
```

The first prompt requests a specific rule, and the second requests proposals.